**Amazon Bedrock's list, family by family**

Amazon Bedrock names 11 Claude models for background compaction on the Messages API. The feature is a beta, requires `compact-2026-09-04`, and fetches a summary while the conversation proceeds on its full history. By family, the models are Claude Fable 5.1 and 5; Claude Mythos 5.1 and 5; Claude Opus 5.5, 5, 4.8 and 4.7; Claude Sonnet 5.5 and 5; and Claude Haiku 5.5. Amazon Bedrock (bedrock-runtime) is a separate entry with its own, different list.